# Design note: two hardening switches on the self-hosted Agent Proxy and their limits

Claude Code's self-hosted Agent Proxy has two environment variables that tighten its behavior. They address different risks, and neither takes effect until you set it.

```bash
SELF_HOSTED_AGENT_PROXY_ACCEPT_INLINE_SECRETS=false
SELF_HOSTED_AGENT_PROXY_BLOCK_DANGEROUS_CLOUD_CALLS=all
```

## Secrets arriving from Anthropic

With the first variable at `false`, the proxy informs Anthropic, and Anthropic declines each request through that proxy that would need a secret saved in the organization's settings, a header value from a bundle's rule, an OAuth sign-in token, or a token made from a saved private key or service account key.

Its reach stops there. Anything saved in the organization's settings remains stored by Anthropic. Values that sessions put in their own requests are a separate matter: by default, checks still carry them, whether they are cookies, tokens in query strings, or API keys sent in a header other than `Authorization`.

## Calls made with the proxy's cloud identity

The second variable matters once the proxy has its own AWS or Google Cloud identity, used from an entry in its secrets file. By default, a session can make whatever calls that identity is permitted on the hosts the entry lists, and that includes writes and secret reads. The AWS or Google Cloud permission limits therefore go in before the entry does.

Set the block variable at the same stage. Use `all`, or give a list of types when sessions need calls that `all` blocks. The blocks are off by default and best effort, so our design treats the identity's permissions as the actual limit and the blocks as an addition to them.